**Update instructions in the system prompt for supervised Claude Sonnet 5.5 agents**

An update instruction is a system prompt request for progress messages at set points, and Claude Sonnet 5.5 follows instructions of this kind. One example asks for a line on what the model is about to do before its first tool call and a short recap at the end. The updates help most in human-in-the-loop work, where a person follows along. Clear out anything that holds updates back first, such as "hold all findings for the final response."